On the Compliance API Activity Feed, an `api_actor` carrying an `apikey_` ID identifies the API key behind a write made through the Claude Enterprise Plugins API. Writes through that API are recorded on the organization's feed under this actor. The `created_by` field of the plugins and versions that the key creates holds the same actor. One exception applies: a write that changes no field or setting records nothing.